**Q: I've been in-house for years and I like a Re: line that spells out our whole theory of the dispute. I assume the litigation-legal plugin's demand drafting does the same?**

No. The `/demand-draft` skill in Anthropic's litigation-legal plugin puts two limits on the Re: line, the subject line that sits between the recipient's address block and the salutation. It has to be concise, and it must not reveal privileged strategy. The skill's own description of the line is "concise; does not reveal privileged strategy". A demand letter is an external document that goes to the counterparty, so the facts, the demand and the consequences belong in the body, which follows the template and drafting rules. The Re: line stays short and keeps privileged strategy out.